**`claude agents --dangerously-skip-permissions`**

`--dangerously-skip-permissions` on `claude agents` is shorthand for `--permission-mode bypassPermissions`. A Claude Code background session started in that mode needs your acceptance of the bypass disclaimer on record, since the mode lets a session you aren't watching act without approval. Either flag shows the disclaimer if you haven't accepted it before. Accepting applies `bypassPermissions` to the sessions you launch from agent view, which is in research preview.

```bash
claude agents --dangerously-skip-permissions
```